**Q: Startup, fresh account. Which parameter gets our Messages API requests into Priority Tier?**

No parameter does that by itself. Priority Tier, where the Claude API prioritizes your requests over all others, works in the Messages API only if your organization holds a capacity commitment, and Anthropic no longer sells those. A new account therefore has no way to buy in.

The `service_tier` parameter only controls the use of capacity you already have: `"auto"`, the default, uses Priority Tier capacity if available and otherwise falls back to your other capacity. Without a commitment, your Messages API calls run at the standard tier with best-effort availability. For guaranteed capacity, contact sales at https://claude.com/contact-sales.